No time of day is free from the chance that a tool call through a Claude Enterprise MCP tunnel fails partway. When it happens, the member or Claude must resend the call, which means that a tool may be called twice for the same request. Long calls are the most exposed, and long-running tools should tolerate repeat calls. The cause of these interrupted calls is the routine closing of the tunnel client's connections.